**Q: If my `PreToolUse` hook hangs or fails to run, how do I find out? I don't want it to go unnoticed.**

Look for the `hook_no_verdict` warning. Version 0.3.325 of the Claude Agent SDK for TypeScript added a `system/informational` warning with that tag. It is sent when a `PreToolUse` hook can't run, can't answer or times out, without refusing its tool call. The tag describes the situation: the hook produced no verdict on the call that it was meant to check. An app that reads the session's messages can match on `hook_no_verdict` and log it or show it to an operator. Releases before 0.3.325 did not have this warning, so it requires that version or a later one.